"Check the console for errors after submitting the form" is the sort of request a developer gives Claude to have it work with an application running in Chrome. Two similar requests are "Take a screenshot of the homepage on a mobile viewport" and "Open my app at localhost:3000 and click the login button". All three are example prompts in the Claude marketplace listing for Chrome DevTools (chrome-devtools-mcp), a plugin operated by asking Claude in this way.